Claude's artifacts, its features and its sophisticated reasoning capabilities are what set it apart for Zapier, according to Anthropic's Claude Enterprise case study on the company. Reid Robinson, Zapier's Lead Product Manager of AI, singled out the artifacts feature: "Artifacts were one of the first things I'd seen that could bring ideas to life so quickly and simply."